**Will Claude always ask before changing something in a connected tool?**

*My understanding is that Claude never saves a draft or edits a record without my okay, so my scheduled tasks are safe to leave alone. Right?*

Not quite. With connectors, which give Claude access to tools such as HubSpot, whether Claude asks for approval before an action like saving a draft or changing a record depends on your permission setting. Scheduled tasks are a separate case: they have their own approval mode, and a newly created one may be set to act without asking. Don't assume your permission setting carries over. After you create a scheduled task in Claude, open it and check which mode it is in.